Noor owns a bakery and wants to know how much bank activity is still waiting to be coded before she can close the month in Zoho Books. The month-end-prep skill in Anthropic's Small Business plugin uses one count as its "needs attention" signal for Zoho Books. Calling `list_bank_accounts` with `filter_by=Status.Active` returns each bank and cash account with `current_balance`, `bank_balance` and `uncategorized_transactions`. That last value counts bank-feed lines the owner has not yet coded. Step 2 of the close reports it per account, in this form:

```
Uncategorised bank transactions:   9 across 2 accounts (Operating 7, Savings 2)
```

The same count then goes into the "Needs attention" row of the Step 6 summary block.